**Enabling Streamable HTTP on a Spring AI WebFlux MCP server**

Serving a Java Model Context Protocol (MCP) server over Streamable HTTP takes one property when the server is built with Spring AI's WebFlux starter, as the `starter-webflux-server` example is. The value is written in capitals as `STREAMABLE`, and the property that receives it is `spring.ai.mcp.server.protocol`:

```properties
spring.ai.mcp.server.protocol=STREAMABLE
```